**One of our Claude Tag Bundles already holds 230 plugins. Can I still manage that list through the API, or am I stuck?**

You can keep it or shrink it, but you can't grow it. In the Claude Tag API (beta, Claude Enterprise organizations only), a request that adds a plugin to a Bundle may carry at most 200 distinct IDs in `plugin_ids`. With more, it returns `400` with `plugin_limit_exceeded`.

Sending your 230 IDs back unchanged works, and so does sending a shorter list. To add a plugin, the whole request has to fit within 200 distinct IDs. Trim carefully: Update Bundle Plugins removes every plugin that you leave out, and removed plugins can't always be added back.